**Alias-mapping environment variables in Claude Code**

`ANTHROPIC_DEFAULT_FABLE_MODEL`, `ANTHROPIC_DEFAULT_OPUS_MODEL`, `ANTHROPIC_DEFAULT_SONNET_MODEL` and `ANTHROPIC_DEFAULT_HAIKU_MODEL` are Claude Code environment variables that control the model name behind each of the aliases `fable`, `opus`, `sonnet` and `haiku`. An alias is a short name that selects a model without an exact version number. Each variable must hold a full model name, or the equivalent identifier for your API provider. Choosing the model that sessions start on is the job of a fifth variable, `ANTHROPIC_DEFAULT_MODEL`.